**Dangerous deletions under sandbox auto-allow**

Oskar lets Claude Code tidy build folders with its commands confined and approved automatically. His worry is a cleanup command that ends up aimed at his whole home directory, so he has been watching every deletion scroll by.

The relevant pieces are the sandbox's auto-allow behavior, which approves sandboxed commands automatically, and the dangerous-path safety check, which looks at removal commands aimed at critical locations. A security change in Claude Code 2.1.116, released April 20, 2026, stopped sandbox auto-allow from bypassing that check for `rm` and `rmdir` targeting `/`, `$HOME`, or other critical system directories. A command like this one became subject to the check even with auto-allow on:

```bash
rm -rf $HOME
```

Before 2.1.116, auto-allow could skip the check, so Oskar runs `claude --version` to confirm he has that release or a newer one.